**Who fits the standard EFS onboarding steps, and who doesn't**

The standard steps assume a new end customer who uses the platform's product and bucket. Five situations depart from them: a user profile exists already, the customer purchases API access from the platform, the customer needs a bucket of their own, the customer serves Claude to customers of their own (customer eligibility rules apply), or people using the platform's product have no way to prompt the model (rules for those products apply). These are the special cases of onboarding for Enterprise Frontier Safeguards (EFS), in beta on Claude Models on Google Cloud (Google managed).